# Decision Guide: Does This Claude Task Need Claude Desktop Open?

In the new Claude experience, where Claude Cowork and chat are merged (rolling out on Pro, Max, and Ultra, and on Team and Enterprise where Chat and Cowork unified is turned on), what a task touches determines whether you can walk away from it.

**The task does not use files or apps on your computer.** More involved work of this kind continues in the cloud after you shut the laptop or leave the page, and the result waits in the conversation. Scheduled tasks, such as a Monday morning inbox summary, can also run in the cloud, so they carry on while the computer is off.

**The task works in a local folder.** Grant access to the folder in Claude Desktop, and keep the app open. Claude can read, organize, and create files there. By default it asks before permanently deleting files in connected folders. That safeguard does not extend to computer use or to files a task keeps for itself, whether in the cloud or on your computer.

**The task needs a website.** Claude can open sites, read pages, click, and fill in forms. It has two routes: the browser built into Claude Desktop, which it reaches only while that app is open, or your own Chrome browser through Claude in Chrome.

**The task needs an application on your machine.** This calls for computer use, in which Claude clicks, types, and navigates your screen directly. Claude Desktop must stay open. Computer use is offered on Pro, Max, and Ultra. For Team and Enterprise organizations it is arriving gradually in beta and works after an owner turns it on.